An instructional coach is reviewing a colleague's worksheet for students working below grade level. It opens with the procedure written out step by step, gives a template with everything filled in except the last blank, and turns an explain-your-method question into four answer choices. Something feels wrong, and she wants words for it.

The math reference of Anthropic's `k12-lesson-differentiation` skill lists all three moves as failure modes under rule R4, alongside keyword strategies. The first is pre-teaching the algorithm before conceptual understanding. The second is a pre-filled template that leaves only the answer blank. The third is multiple-choice when the original task requires open production, where students were meant to produce the response themselves.

R4's governing principle is that below-level scaffolds support thinking without revealing answers, and Claude is told to avoid these patterns when it builds the Below-tier worksheet.